**Why would an MCP elicitation link be a phishing risk if my own server made it?**

*My server is honest and the URL points somewhere legitimate. Where's the danger?*

The danger lies in who opens the link. URL mode elicitation in the Model Context Protocol (MCP) directs a user to an external URL for sensitive interactions that must not pass through the MCP client. That URL is returned to whoever triggered the request, and an attacker can send it on to a victim. The person who opens it may therefore be someone other than the person it was generated for.

For that reason, the MCP specification (2026-07-28) says the server **MUST** verify the identity of the user who opens the URL before accepting information. The check comes first, and only afterwards does the server accept what the user supplies.